Working with Claude and viewing account pages happen in two different places under Claude for Government. To use Claude itself, a person opens a Claude app, for example Claude Desktop. To see account pages, the person opens a browser, enters the agency's Claude for Government address followed by `/gateway`, and signs in. That browser destination is the Claude for Government web portal.